**I gave the Bash sandbox write access to a path that's really a symlink to another directory, and now writes aren't allowed. What changed?**

In Claude Code 2.1.323 the Bash sandbox started ignoring write access granted through a symlink that sits in a writable folder and leads elsewhere or to a missing path. The change covers macOS, Linux and WSL. If your grant names such a link, it no longer gives write access. The fix the changelog gives is to grant the real path instead, meaning the directory the link points to rather than the link itself.